**I never trust my own cron strings. After scheduling a Claude agent, do I have to wait a week to see whether I got it right?**

No, the create response tells you immediately. Creating a scheduled deployment in Claude Managed Agents (beta) returns a deployment object whose `schedule.upcoming_runs_at` lists the next fire times:

```json
{
  "id": "depl_01xyz",
  "status": "active",
  "paused_reason": null,
  "schedule": {
    "type": "cron",
    "expression": "0 20 * * 5",
    "timezone": "America/New_York",
    "last_run_at": null,
    "upcoming_runs_at": [
      "2026-05-09T00:00:00Z",
      "2026-05-16T00:00:00Z",
      "2026-05-23T00:00:00Z"
    ]
  }
}
```

Compare those timestamps with what you intended. They appear in UTC here, so `2026-05-09T00:00:00Z` is Friday, May 8 at 8:00 PM in New York. The object also reports `id`, `status`, `paused_reason` and `last_run_at`.